Before a model follows a vacation-planning prompt, the AI application gathers context for it: available dates, preferred airlines and hotel types, and places enjoyed on earlier trips. That information can live on separate Model Context Protocol (MCP) servers, with the dates at `calendar://events/2027-06` on a calendar server, and the rest at `travel://preferences/europe` and `travel://past-trips/spain-2023` on a travel server. The user picks these URIs and the application reads all of them first. MCP calls such read-only context items resources.